**New to evals. Nobody here has a viewer for prompts, so how do I lay out my Claude app's test inputs for review?**

Use a markdown file. Open it with a table of `id`, `tags`, `expected` and the path of any attached file, then give each case its own section with the input text in a fenced block. Make the fence longer than any run of backticks inside that text, so a line of backticks in a case can't close the block early. Here the input contains three backticks, so the fence uses four:

`````markdown
| id | tags | expected | file |
|----|------|----------|------|
| 1  | code | fixes the typo | |

## 1
````
Why does this fail?
```
pritn("hi")
```
````
`````